**What does `--renew-before=720h` do? Saw it in a scheduled job for our MCP tunnel.**

It makes certificate renewal conditional on how much validity is left. The flag belongs to the setup component's `renew-cert` command, used in Docker Compose deployments of MCP tunnels on Claude Platform (research preview) that have programmatic access. The value 720h equals 30 days, and while the server certificate has more than 30 days remaining, the command does nothing.

```bash
docker compose run --rm setup renew-cert --output=dir:/data --renew-before=720h
```

That no-op behavior is why your job can run on a fixed schedule safely. Make sure it runs from inside the `mcp-tunnel/` directory. You remain responsible for monitoring expiry and getting the certificate renewed before it lapses.